**Just confirming my understanding: in Claude Managed Agents, I can pick where inference runs for an individual session, not only for the agent as a whole?**

That's correct. The setting is `inference_geo`, and it chooses where inference runs. Anthropic's August 7, 2026 announcement for Claude Managed Agents says it can be set at either of two levels: per agent or per session. So the location does not have to be decided only at the agent level; a developer can also choose it for a particular session. The option appeared in the same announcement as session budgets, which put a hard cap on a session's spend at list rates.